**Q: New to this plugin. If a routing's run time column says 0.12 and nothing else, how does it know whether that's hours or minutes?**

It doesn't guess. The data-consolidate skill in Claude for Manufacturing tells Claude to read the time unit of a routing or operation actuals file from the header, such as `setup_hours` or `run_min_per_unit`, or from a unit column. The unit is never inferred from the size of the number. The skill's own example is the value you mention: 0.12 is a plausible run time in hours and also in minutes. Where neither the header nor a unit column declares a unit, the unit is set to `undeclared` and the row is flagged.